A crossword-hint app already gathers its own service traces in an OpenTelemetry Collector that nobody has reconfigured since installation. The developer plans to have the Claude API deliver its spans to the same Collector, and she looks up which port it uses.

The number she finds is the obstacle. By default, a Collector's OTLP/HTTP receiver listens on port 4318. A Claude API telemetry destination, the endpoint that receives the spans, has to be an OTLP/HTTP endpoint that accepts protobuf encoding at an HTTPS URL on port 443.

She can close the gap in either of two ways. One is to set the receiver itself to accept HTTPS on port 443. The other is to leave the receiver on 4318 and put a load balancer or reverse proxy in front of it, then give the Claude API that front address.